Following an old tutorial, a hobbyist building a crossword-clue generator tries to decide how many tokens the model may spend on reasoning. The tutorial sets `budget_tokens` by hand, and she wants to know what number suits today's models.

The tutorial describes extended thinking, the manual `budget_tokens` mode of earlier Claude models. The four models she is considering use adaptive thinking instead, in which the model decides how much to think, steered by the effort parameter:

| Model | Thinking |
| :-- | :-- |
| Claude Fable 5.2 | Adaptive (always on) |
| Claude Opus 5.6 | Adaptive (always on) |
| Claude Sonnet 5.6 | Adaptive (always on) |
| Claude Haiku 5.5 | Adaptive |

Claude Haiku 5.5 is the only one of the four not marked always on. Rather than choosing a token count, she adjusts effort.